**I spotted `identity.anthropic.com` in the query string of my Claude Platform OAuth callback, though I only ever called `auth.claude.com`. Is something off?**

That's expected. After the person approves, Claude Platform OAuth (beta) redirects the browser to your `redirect_uri` with an `iss` parameter whose value is `https://identity.anthropic.com/users`. It differs from the host of the endpoints. Your handler should confirm that `iss` is present and equals that string.

Two more query parameters arrive with it. `state` must be the same value that you sent in the authorization request, so check that it matches. `code` is the authorization code, which you exchange at the token endpoint, `https://auth.claude.com/v1/oauth/token`.